A script that deletes an RBAC Group's Claude Code managed settings can end up unsure whether its change went through. In the Claude Code Managed Settings API, a beta limited to Claude Enterprise organizations, there is a status after which a write may already have taken effect even though the response was an error. The script can safely retry the write in that case. The status with this behavior is `503`.